A site reliability engineer remembers a Claude Code session in which the response stopped arriving partway through and nothing further happened. He wants to know how long he should wait if that occurs again.

Responses from the API arrive as a stream, piece by piece, and a stream can stall. Claude Code 2.1.105 improved the handling of stalled API streams. From that version, a stream aborts after 5 minutes of no data, and Claude Code then retries the request non-streaming. Before the change, a stalled stream could hang indefinitely.

The 5 minutes measure silence on the stream: the trigger is the absence of data for that long. If the engineer sees a response stall on 2.1.105, he can expect the abort and the non-streaming retry once those 5 minutes have passed.